Hundreds of gene set libraries, among them libraries for GO, pathways, diseases, tissues and drugs, can be reached through one Model Context Protocol (MCP) server in the Claude marketplace, according to its listing. An enrichment analysis there is not limited to a single library, because several Enrichr libraries can be queried at the same time. The server, made by Tianqi Tang, is called Enrichr MCP Server.